The YELLOW output of nda-review, a skill in Anthropic's commercial-legal plugin (claude-for-legal repository), begins with an executive summary of one-line actionable edits, such as "Strike non-solicit clause (Section 6)". Each flagged item then gives its section, what it is, why it was flagged (the playbook position it hits, or "playbook is silent on this"), risk ratings, and a likely resolution: accept, push back, or depends on deal context. A table lists the checks that passed. The next step is to ask the approver about the flagged items, then route to signature if they're okay with it.